`updated_at` and `created_at` are two `order_by` values with different jobs on the Claude Compliance API's `GET /v1/compliance/apps/sessions/remote`, which lists sessions run in the cloud. The first is for polling sessions with new activity, and its first-page `updated_at.gte` or `updated_at.gt` must fall within the last 30 days. The second is the default and reads older sessions. A bound that is too old produces this 400 `invalid_request_error`:

```text
With order_by=updated_at, updated_at.gte or updated_at.gt must be within the last 30 days. To read older sessions, use order_by=created_at.
```